# Code review: a hand-written transcript summarizer for a Claude agent

Under review is the rendering loop of `demo_compact`, the Python compaction sample in the Claude Cookbook (published March 20, 2026). Compaction here means replacing a long conversation with a summary of it.

```python
lines: list[str] = []
for msg in messages:
    role = msg["role"]
    content = msg.get("content", "")
    if isinstance(content, str):
        lines.append(f"[{role}] {content}")
    elif isinstance(content, list):
        for block in content:
            bt = block.get("type", "?")
            if bt == "text":
                lines.append(f"[{role}] {block['text']}")
            elif bt == "tool_use":
                lines.append(f"[{role}→tool] {block['name']}({block.get('input', {})})")
            elif bt == "tool_result":
                body = block.get("content", "")
                body = body if isinstance(body, str) else json.dumps(body)
                lines.append(f"[tool_result] {body[:200]}{'…' if len(body) > 200 else ''}")
transcript = "\n".join(lines)
```

**Rendering.** String content and `text` blocks come out as `[role] text`, and tool calls as `[role→tool] name(input)`. A tool result keeps its first 200 characters only, after `json.dumps` has serialized any non-string body. Text past that point in a long file read is missing from the transcript.

**Summarizing.** The transcript goes, inside `<transcript>` tags, into one `client.messages.create` call capped at `max_tokens=1024`. The instruction reads: "Summarize the following agent transcript, preserving key decisions, facts learned, and open threads. Be concise."

**Return value.** The summary is read from `resp.content[0].text`, where `resp` is that call's response, and the whole history becomes `[{"role": "user", "content": f"[conversation summary]\n{summary}"}]`. The summary is therefore an ordinary user message marked by a text label.

**Recommendation.** The function works as a teaching sample. For a tested implementation, use the Claude API's `compact_20260112` context edit with the beta `compact-2026-01-12`. It returns a typed `compaction` content block that fits natively into the conversation, and it handles tool-use pairing across the summary boundary.